**Honestly, I'm short on time this sprint. The health checklist for our Claude API eval came back clean, so can I skip opening the raw cases myself?**

Open a few anyway. A second pair of human eyes on raw cases catches things that no checklist does, so a clean checklist result doesn't make your read redundant. The job is small: you aren't expected to go through the whole set, only a handful of cases. It applies even when someone else, or a coding agent, has already scripted checks over every case and closely read a sample of twenty to fifty. Your own read comes in addition to those passes.